**Importing package.json from Anthropic's TypeScript Vertex package**

A TypeScript developer who wants to import the `package.json` file of Anthropic's Google Vertex package needs a release that supports that import. Support for importing `package.json` from each package arrived on 2026-12-09. For the package kept under `packages/vertex-sdk` in the `anthropics/anthropic-sdk-typescript` repository, the release that added it was version 1.2.0.